`CLAUDE_CODE_PLUGIN_SEED_DIR` is the means by which an operator pre-populates a plugin marketplace for Claude Code. Marketplaces are the catalogs from which Claude Code installs plugins. Any marketplace that was pre-populated this way is called seed-managed. The label has a practical effect, because Claude Code handles a seed-managed marketplace as read-only, and changes to its content have to come from whoever maintains the seed image.